**New to this API. What goes in the body when I set a member's spend limit, and what gets rejected?**

For `POST /v1/organizations/spend_limits` in the Claude Enterprise Admin API (public beta, Enterprise plans with usage credits enabled), two fields are required: `scope`, which identifies the member, and `amount`, the new limit. The third, `period`, is the recurring window and is optional, defaulting to `"monthly"`.

```json
{"scope": {"type": "user", "user_id": "user_01AbCdEfGh"}, "amount": "75000", "period": "monthly"}
```

Any `period` other than `"monthly"` returns 400 "period: not yet supported". A badly formed user ID returns 400 "scope.user_id: malformed", and an ID for someone outside your organization returns 400 "scope.user_id: not a member of this organization".